For one weekend, an online costume shop wants its scheduled catalog-tagging agent to work through the Halloween stock with no spending limit, then return to a limit on Monday. The TypeScript developer fears that lifting it is permanent.

On a scheduled deployment in Claude Managed Agents (beta), it is reversible. The deployment's `budget` is an optional cap copied onto each session it starts, and sending `"budget": null` removes it. The spelling depends on the client:

- TypeScript: `budget: null`
- Python: `budget=None`
- Ruby: `budget: nil`
- C#: `Budget = null`
- CLI: `--budget null`

Unlike with a session, a budget can be set on the deployment again later, so Monday's update simply passes a new `budget` object. Both changes apply to runs started afterward. Any session that is already running keeps the cap it started with.